Exploring, refining and sharing visual ideas at an early stage, whether as a product prototype, a slide deck or an animation, is how the builder of Claude Design puts his own tool to use. That builder is Nate Parrott, who works as a product designer at Anthropic. He laid out this approach in an article published on July 24, 2026, while Claude Design was in beta.